Checking an order's status in your own backend is work that your application, not Anthropic, carries out for a Claude Managed Agents agent. Describe it in `tools` with a name, a description, a JSON Schema for the inputs and a permission policy. `lookup_order` is a valid name; `read`, `mcp__orders` and `ant__orders` would each fail with a 400, because built-in agent tool names and those two prefixes are off limits. Such an entry is a custom tool:

```json
{
  "type": "custom",
  "name": "lookup_order",
  "description": "Read the status of an order.",
  "input_schema": {
    "type": "object",
    "properties": { "order_id": { "type": "string" } },
    "required": ["order_id"]
  },
  "permission_policy": { "type": "auto" }
}
```